**A colleague says we have 48 hours to react to Anthropic's safety alerts. I'd heard days. Who's right?**

It depends on whether your company confirmed the program requirements when it accepted the terms for Enterprise Frontier Safeguards (beta).

* **Confirmed:** Your colleague is right. Respond to Anthropic's alerts within 48 hours and report back within 7 days. If the company applied in the Verification Portal, its security contact must also be reachable 24/7 for these alerts.
* **Not confirmed:** You are right. You have days rather than hours to respond, and Anthropic doesn't ask for 24/7 coverage. Route alerts to a queue that someone checks every working day.

In either situation, Anthropic expects Safety Cases to be rare.